Upgrading a conversation from the Claude model it started on to another one can leave earlier `thinking` blocks that the new model does not read. Mismatch entries that follow such a switch are normal on the Claude API and carry no charge. They come from preserved thinking's model check, which considers which model produced a block, and not from the prefix check, which considers whether earlier history was edited. These entries are the ones labeled `model_binding_mismatch`.